A homemade check in a tide-table app's GitHub Actions job treats the expiry number in a login response as a calendar date and keeps reporting that the Claude API credential is long dead. The developer wants to know what a healthy response really holds.

The login is a Workload Identity Federation (WIF) exchange: the job hands over GitHub's signed identity token and gets a short-lived Anthropic access token back. Two fields mark success. The `access_token` field holds the token, which begins with `sk-ant-oat01-`. The `expires_in` field gives its lifetime as a count of seconds, not a date.

So the check should confirm the `sk-ant-oat01-` prefix and read `expires_in` as seconds. A denied exchange looks different: a `401` `authentication_error` with the message `Authentication failed`. Jobs that use an Anthropic SDK client can skip expiry tracking, since the SDK refreshes the access token automatically before it expires.